**Q: Some of our engineers use Claude Code on Amazon Bedrock and a few use Anthropic profiles. Will deploying `forceLoginMethod` or `forceLoginOrgUUID` lock them out?**

Only if certain other credentials are on the machine. Cloud provider sessions such as Amazon Bedrock, and sessions using an Anthropic profile or federation credential, are blocked when one of these is also present:

* `ANTHROPIC_API_KEY`
* `ANTHROPIC_AUTH_TOKEN`
* an `apiKeyHelper` credential
* an API key saved by an earlier Claude Console login

Remove the leftover credential and the session starts. Cloud provider sessions authenticate against the provider, so its access policies govern them. For profiles, the two keys don't check which organization the profile belongs to.